**Handover letter: the support agent on the Claude API**

Hello Priya,

You are inheriting a few settings that look odd until you know why they are there.

`max_tokens` is much higher than our replies are long. We run with thinking on, and in that mode the limit covers thinking and tool calls too. A tidy low number could end a request before the customer gets a word of answer.

The prompt says that time matters, and every turn shows the elapsed time against our limit. We added both to shorten the ordinary conversation, not only the worst ones. If you move them, measure again yourself. The documented figures for this technique hold only for the placement that was measured.

You will see a trail of old clock readings in each conversation. Please don't replace them with one line that gets updated. A new reading is appended after the newest user message, and rewriting earlier content would stop the cached prompt prefix from matching.

The loop has a cap on calls, and one turn before it we tell the model that the next call is its last. That warning is placed by the same rules as the clock. It can be its own new message, or in the in-message form it goes at the end of every tool result from that turn. If you change models, find out first how the new one treats such text, since some models take application text in or right after a tool result for a possible prompt injection.

Finally, whenever the latency target changes, reopen the SDK client's timeout and retry settings and compare them with the new target. They help bound how long our slowest tasks run.

Daniel